Delete file in the Compliance API (Claude Enterprise only) has a limit for files uploaded to a chat with code execution on. Such a chat keeps a copy of the upload for running code, and Delete file does not remove that copy. Getting rid of it means deleting each chat that uses the file.